The finance lead of a regional furniture chain is preparing two comparisons for her board: one of rival stores, and one of the delivery carriers the chain might hire. She is unsure which measures suit each group.

According to the competitive-analysis skill in Anthropic's anthropics/financial-services repository, the two industries run on different numbers. Retail's key metrics are same-store sales, inventory turns and sales per square foot. Logistics has four: volume, cost per unit, on-time delivery percentage and capacity utilization. These lists belong to Step 0 of the skill's workflow, where Claude is told to identify the 3-5 metrics an industry actually runs on and apply them consistently across every competitor. Her store comparison would show the three retail measures for each rival, and her carrier comparison would show the four logistics measures for each carrier.